Work that spans IT, HR, Customer Service, Security, Risk and other departments can be run from Claude as governed workflows and actions, with the ServiceNow permissions and security controls a user already has still respected. That claim comes from the Claude marketplace listing for the ServiceNow connector, which describes the workflows as cross-departmental.